`reportWebinarDetails` is the operation ID of `GET /report/webinars/{webinarId}`, which gets webinar detail reports in the Zoom Meetings API. The webinar reports follow the same layout as the per-meeting reports under `/report/meetings/{meetingId}`, with subpaths for participants, polls, Q&A and survey. The Zoom plugin for Claude in anthropics/knowledge-work-plugins records these five operations in its Meetings reference, against the base URL `https://api.zoom.us/v2`.

```text
GET /report/webinars/{webinarId}               reportWebinarDetails
GET /report/webinars/{webinarId}/participants  reportWebinarParticipants
GET /report/webinars/{webinarId}/polls         reportWebinarPolls
GET /report/webinars/{webinarId}/qa            reportWebinarQA
GET /report/webinars/{webinarId}/survey        reportWebinarSurvey
```